Furiwake (lead routing) and Shoudan (Salesforce opportunity updates) ran on Sonnet, Anthropic's smaller model, as of Shahboz Ibragimov's October 16, 2026 post about his Nakama fleet on Claude Managed Agents, because both follow a written rulebook. Sabaki (lead triage), Nokori (meeting follow-ups) and the coordinator ran on Opus, the larger model, because their work needs more judgment. He said the coordinator needs Opus most, since it edits the other agents' instructions and one bad edit would reach every agent.